A game studio's support bot runs on Claude Haiku 5.5 and starts slow account recovery jobs. When a job finishes just as the player types something new, the app bundles both into one message. The bot answers the player but at times ignores the finished job.

The bot uses async tools on the Claude Messages API, where a slow call is first answered with `status: "running"` and its outcome arrives as a late `tool_result`. After Claude has ended its turn, the usual approach puts a ready result before the user's text in the same message. Claude Haiku 5.5 disregards a late result more often in that arrangement. On this model, split the delivery in two. Send the ready result in a request of its own, wait for Claude's response, and then send the player's text in the next request.